**Does the task budget number that Claude sees get fixed at the start of the run, or does it move while the model works?**

It moves. With task budgets (Claude API beta, header `task-budgets-2026-03-13`), the server injects a budget-countdown marker throughout the conversation, showing how many tokens remain in the current agentic loop. The figure updates as the model generates thinking, tool calls and output, and also as it processes the tool results you send back.

A supported model such as `claude-opus-5-6` uses this signal to pace itself and finish gracefully as the budget is consumed. The injection happens server-side, so your request only needs `task_budget` inside `output_config`. The marker is visible to the model alone; API responses don't expose the remaining amount.